**Q: My credentials are fine, yet Claude Code says there's no sign-in I can use here. Can an employer restrict which providers it connects to?**

It can. Managed settings let an organization limit the API providers that Claude Code may use, and three messages reflect that:

```
Your organization's managed settings allow Claude Code to use: <providers>
Your organization's managed settings allow Claude Code to use no API provider at all
Your organization's managed settings (allowedProviders) leave no sign-in you can use here
```

The first lists the permitted providers, and the second says that none are permitted. The third matches your case: the `allowedProviders` setting, as your organization configured it, leaves you without a usable way to sign in.